Claude Managed Agents (beta) assigns tool execution according to the type of tool. Built-in tools are run automatically inside the session sandbox, with no handling by your code. Custom tools, which you declare with JSON Schema, are executed by your client. The signal to run one is an `agent.custom_tool_use` event arriving from the session. This differs from a Messages API loop, where your code iterates `tool_use` blocks, runs each tool, and returns `tool_result` messages.